**Capture compared with injection in the Zoom Video SDK for Windows**

Zoom's official Windows samples pair each raw data capture sample with an injection sample. Capture takes media out of a session as raw data, and injection feeds raw data in. The samples guide in the Zoom plugin's Video SDK Windows skill lists three of each.

| Media | Capture sample | Injection sample |
|---|---|---|
| Video | VSDK_getRawVideo: remote video to YUV420 frames | VSDK_sendRawVideo: YUV420 frames to a virtual camera |
| Audio | VSDK_getRawAudio: session audio to PCM samples | VSDK_sendRawAudio: PCM samples to a virtual mic |
| Share | VSDK_getRawShare: screen share to YUV420 frames | VSDK_sendRawShare: YUV420 frames to a screen share |

Video and share both use YUV420 frames, while audio uses PCM samples.

On the capture side, data arrives through callbacks. VSDK_getRawVideo implements `IZoomVideoSDKRawDataPipeDelegate`, and its override of `onRawDataFrameReceived(YUVRawDataI420* data)` reads the dimensions with `GetStreamWidth()` and `GetStreamHeight()` and the three planes with `GetYBuffer()`, `GetUBuffer()` and `GetVBuffer()`. Resolution and rotation handling are part of that sample too. VSDK_getRawAudio offers mixed audio from all participants as well as per-user audio. Its `onMixedAudioRawDataReceived(AudioRawData* data)` reads `GetBuffer()`, `GetBufferLen()`, `GetSampleRate()`, which is 32000 Hz, and `GetChannelNum()`, which is 1 or 2.

On the injection side, the app implements a source. For video the interface is `IZoomVideoSDKVideoSource`: VSDK_sendRawVideo creates YUV frames, sends them with `sendVideoFrame()`, and controls the frame rate. For audio the interface is `IZoomVideoSDKVirtualAudioMic`: VSDK_sendRawAudio sends PCM audio and matches the sample rate.